**Four needs, four kinds of component**

Owen leads a payments team and lists what he wants from Claude Code: house review rules, a specialist for handed-off work, a check after every edit, and access to an internal tool.

A Claude Code plugin, a directory installed as one unit, has a component for each need:

- **Skills** are instructions in a `SKILL.md` file. Claude loads them when they are relevant, and Owen can also run one as a command. They suit the review rules.
- **Agents** define subagents to which Claude can delegate work.
- **Hooks** are commands that Claude Code executes at lifecycle points, for example after each edit.
- **MCP servers** are tool servers, and Claude Code connects to them for as long as the plugin is enabled.

A plugin can hold other component types too.